**Checking my understanding of the On-Call Kit's weather report: the report can get refreshed even when nothing shows up in the channel, right?**

Right. The opt-in weather routine in the On-Call Kit's `templates/routines.md` (anthropics/oncall-kit) treats the two outputs differently. It tells Claude to post to the channel only when one of the weather skill's gates, the event conditions for posting, fires. The report itself, which can be a canvas or a file in the repo, is to be updated on every full cycle whether or not a gate fired:

```
Post
to this channel only when one of the skill's gates fires; update the
{{report canvas / repo file}} every full cycle regardless.
```

Note the words "full cycle". Most scheduled firings exit early at the skill's cadence guard after two reads and post nothing.